**Q: What's `caller` on a computer tool_use block? I assumed every call comes straight from the model.**

That assumption doesn't hold in every case. In the Claude Messages API, a computer toolset tool-use block carries a `caller` field of type `ToolUseCaller`, and the field exists to say which party invoked the tool call. There are two possibilities: the model made the call directly, or a server tool made it on the model's behalf.

The field appears on blocks such as `ComputerScreenshotToolUseBlock` and `ComputerScrollToolUseBlock`, next to `type`, `id`, `input`, `name` and `toolset_name`. To tell a direct call from one issued by a server tool, read `caller`.